A crossword editor who dabbles in Rust wants a terminal command that asks Claude for clue ideas and prints the answer as plain text.

With Anthropic's Rust SDK (in beta), that is one Messages request. `MessageCreateParams::new`, from `anthropic::types::messages`, takes three arguments in order: the model, the messages and `max_tokens`.

```rust
use anthropic::Client;
use anthropic::types::messages::{MessageCreateParams, MessageParam};

#[tokio::main]
async fn main() -> anthropic::Result<()> {
    let client = Client::from_env()?;
    let params = MessageCreateParams::new(
        "claude-opus-5-6",
        [MessageParam::user("Suggest three crossword clues for OTTER.")],
        16000, // max_tokens
    );
    let message = client.messages().create(&params).await?;
    println!("{}", message.text());
    Ok(())
}
```

`client.messages().create(&params)` sends the request and is awaited because the SDK is async only. Returning `anthropic::Result<()>` lets `?` pass errors up, and `message.text()` gives the text of Claude's reply.